Switching off Anthropic's Compliance API at the parent organization, which centralizes identity, SSO, and SCIM for a Claude Enterprise tenant, doesn't necessarily switch it off everywhere below. An owner who expects a tenant-wide shutoff should check the workload organizations under the parent. The API remains on in each linked Claude Console organization that has Enterprise Frontier Safeguards, and such an organization can't turn it off itself either.